**Decision guide: is skill-creator the right plugin for the task?**

Anthropic's skill-creator plugin exists to create new skills, improve existing skills and measure skill performance. Its README lists the requests it is meant for, and they can be checked as four questions.

1. **Is there no skill yet?** A user who wants to create a skill from scratch is within the plugin's stated use.
2. **Does a skill exist but need changes?** The README says to use skill-creator when users want to update or optimize an existing skill.
3. **Does the skill need testing?** Running evals (evaluations) to test a skill is a listed use.
4. **Is a benchmark wanted?** The plugin is also for benchmarking skill performance with variance analysis.

A yes to any one of these questions matches a use that the README names.

**Where to find it.** The plugin lives in the `plugins/skill-creator` folder of the GitHub repository anthropics/claude-plugins-official. That repository is the home of Anthropic's own plugins, and its `/plugins` directory contains the internal plugins that Anthropic develops and maintains.

**What to check first.** The repository's main README carries a general warning about plugins: "Make sure you trust a plugin before installing, updating, or using it." It adds that Anthropic does not control what MCP servers, files or other software are included in plugins, and cannot verify that they will work as intended or that they won't change. It directs readers to each plugin's homepage for more information.